**`evaluated_permission` and the client's duty in Claude Managed Agents**

`evaluated_permission` is a field on tool-use events in a Claude Managed Agents session, the term for one agent run. When its value is `ask`, the tool call is paused and the client must reply with a `user.tool_confirmation` event. The rule covers every such event, and the time to reply is when the tool-use event arrives, since a paused call waits indefinitely. In language-neutral pseudocode:

```text
on a tool-use event:
    if evaluated_permission is ask:
        send user.tool_confirmation
```